The detekt baseline in the anthropics/anthropic-sdk-java repository is the set of files matching `config/detekt/baseline-*.xml`. It is one of two ways to suppress a detekt finding and is meant for pre-existing violations that will be fixed later. The files are regenerated, not edited by hand; `./scripts/detekt-baseline` does the regeneration. Permanent, intentional exemptions use `@Suppress("RuleId")` at the declaration instead.